**Q: I got a `StreamResponse` back from a blocking Claude call in Java and just assigned it to a variable. What's the proper way to hold it and read the chunks?**

Declare it as the resource of a try-with-resources statement, and read from it inside the block. A synchronous `createStreaming` call in the Anthropic Java SDK returns `com.anthropic.core.http.StreamResponse<RawMessageStreamEvent>`. Its `stream()` method exposes the chunks, which you can consume with `forEach`, for example.

```java
import com.anthropic.core.http.StreamResponse;
import com.anthropic.models.messages.RawMessageStreamEvent;

try (StreamResponse<RawMessageStreamEvent> streamResponse = client.messages().createStreaming(params)) {
    streamResponse.stream().forEach(chunk -> {
        IO.println(chunk);
    });
    IO.println("No more chunks!");
}
```

Each `chunk` is one event from Claude's response, and `params` is your `MessageCreateParams`. To compile on a JDK earlier than 25, write `System.out.println(...)` where the snippet has `IO.println(...)`.